`skipWebFetchPreflight` is a boolean key for Claude Desktop on third-party (3P) deployments, available since 1.37937.0 and off by default. Before fetching a page, Claude Code's WebFetch tool asks `api.anthropic.com` whether the domain is on Anthropic's content blocklist. With the key on, Code sessions fetch without that lookup and never contact the host for it. With it off, every fetched hostname is sent to Anthropic where the host is reachable, and every WebFetch in Code sessions fails where the host is blocked. Turn it on when the host is blocked. If `disabledBuiltinTools` lists `WebFetch`, no lookup happens, whatever this key says.